**Writing our device policy for Claude Enterprise with CMEK. What minimum app versions should the chat search line specify?**

Put in two numbers: 1.260916 or later for Claude for iOS, and 1.261123 or later for Claude for Android. At those versions, the terms people type into chat search stay out of the request URL.

This matters with a customer-managed encryption key (CMEK) because terms sent in a URL might be recorded in logs outside your key. Word the policy narrowly, though. The version floor addresses chat search only. Search boxes that look up projects, artifacts, or members by name send the typed terms in the request URL, on the web and in the apps.